**Reference `SessionStore` adapters in the Claude Agent SDK for TypeScript**

The `examples/session-stores/` directory of the anthropics/claude-agent-sdk-typescript repository holds three reference `SessionStore` adapters, one each for S3, Redis and Postgres. A `SessionStore` is the backend where the SDK keeps a mirrored copy of session transcripts. All three adapters are reference implementations only. They are not published to npm, they are not included in the `@anthropic-ai/claude-agent-sdk` package, the repository's CI neither builds nor tests them, and they are not maintained as production code.